Adobe for Claude has listed tools beyond its asset tools, the ones whose names start with `asset_`. The Claude marketplace listing for this Adobe plugin also includes `acrobat_proxy`, `acrobat_readonly_proxy`, `adobe_mandatory_init`, `animate_design`, `change_background_color`, `convert_pdf_to_indd`, `boards_create_new_board`, `boards_add_items_to_board`, and `create_firefly_board`. These nine names appear in the same tool list as asset tools such as `asset_search`.